**The computer use tool on AWS: three platforms, three model lists**

The computer use tool lets Claude take screenshots and drive the mouse and keyboard in an environment you control. Three AWS-related platforms offer it through the Messages API, and their model lists differ.

**Amazon Bedrock.** Computer use is available with Claude Fable 5.1, Mythos 5.1, Fable 5, Mythos 5, Opus 5.5, Opus 5, Opus 4.8, Sonnet 5.5, Sonnet 5 and Haiku 5.5. Just two models have beta status here: Claude Opus 4.7 and Claude Haiku 4.5.

**Amazon Bedrock (bedrock-runtime).** This is a separate listing from plain Amazon Bedrock. The available models are Claude Fable 5.2, Mythos 5.2, Fable 5.1, Mythos 5.1, Fable 5, Opus 5.6, Opus 5.5, Opus 5, Opus 4.8, Sonnet 5.6, Sonnet 5.5, Sonnet 5 and Haiku 5.5. Claude Mythos 5 is absent from that list.

**Claude Platform on AWS.** Here the tool is available for Claude Fable 5.2, Fable 5.1, Fable 5, Opus 5.6, Opus 5.5, Opus 5, Opus 4.8, Sonnet 5.6, Sonnet 5.5, Sonnet 5 and Haiku 5.5. The list contains no Claude Mythos model.

Both bedrock-runtime and Claude Platform on AWS have five beta models: Claude Opus 4.7, Opus 4.6, Opus 4.5, Sonnet 4.6 and Haiku 4.5. The same five are in beta on the Claude API, on Claude Models on Google Cloud (Anthropic managed and Google managed), and on Microsoft Foundry hosted on Anthropic.

Comparing the three AWS lists, Claude Mythos 5 appears only under Amazon Bedrock, whereas Claude Fable 5.2, Opus 5.6 and Sonnet 5.6 appear only under bedrock-runtime and Claude Platform on AWS.